If a colleague can't open a design you made with Claude Design, check whether you have shared it, because designs stay closed to others until then. Team review happens in one place once access is granted: reviewers can change the design directly or leave comments for Claude. To set this up, use the Share button, add the people involved and grant them edit access.